Monday's approval report at a restaurant-inventory software company flags three chains, and the engineer on duty has to decide what each flag calls for. The product uses the Claude API, and the company offers Enterprise Frontier Safeguards (EFS).

The first chain's user profile shows `programs.efs.status` (`Programs.Efs.Status` in C# and Go) as `rejected`. The response is to move that chain's traffic off EFS.

For the second chain, an EFS feature that the product relies on reads `inactive`. Nobody at the company removed that chain's eligibility mark, so the engineer asks the company's Anthropic account team about it.

The third chain gets zero data retention (ZDR) instead of EFS. Neither response above applies to it: for a ZDR customer, the rules for stopping ZDR replace both the `rejected` handling and the `inactive` handling.